**A Claude sign-in succeeded, but the response names nobody**

If a token response from signing in with Claude (Beta Service) tells an app nothing about who logged in, check whether `openid` is among the scopes. Without that scope the response lacks `id_token`, the single field that identifies the person. A similar dependency governs long-lived access: leave `offline_access` out of the sign-in and there is no `refresh_token`. In that case the countdown of seconds to the refresh token's expiry, `refresh_token_expires_in`, is missing as well.